The rfq-to-quote skill in the Claude for Manufacturing plugin treats a revised customer drawing as grounds for redoing its design step, step 7, where an internal estimating model is built for each line of the quote. Only the lines the new revision touches are redone. Each of them gets a new model, a new geometry estimate and a new Gate 3, the point where the estimator confirms the design. The estimator's earlier yes at Gate 3 covered the previous revision and nothing else, so hours and price for those lines follow from the new confirmation.